**Q: I've only seen a shell script example for giving Claude Desktop the Box client secret. Our fleet is Windows. What's the equivalent?**

Use a `.cmd` file. For the Box connector in Claude Desktop on third-party inference, the Windows client secret helper script, which prints the Box OAuth client's secret as JSON, can be saved at a path such as `C:\Program Files\Corp\box-mcp-secret.cmd` with this content:

```bat
@echo off
echo {"clientSecret":"YOUR_BOX_CLIENT_SECRET"}
```

The JSON object must be the only thing on stdout. Be aware that anyone who can read the file can read a secret written into it. If your Windows devices have a secret store or vault CLI, make the script read the secret from there instead. Distribute the file through device management, into a folder that only administrators can change.